A platform lead at an analytics firm has been asked to give the research team its own named area in the company's Anthropic organization. He wants it recorded in a configuration file along with the rest of the infrastructure.

The Anthropic Terraform provider, now in public beta, defines a workspace with the `anthropic_workspace` resource, which takes a `name` argument. The README's example happens to match his case:

```hcl
resource "anthropic_workspace" "research" {
  name = "research"
}
```

This block goes in a configuration that also declares the provider with `source = "anthropics/anthropic"` and sets `organization_id` in the `provider "anthropic"` block. To apply it, he first sets up a credential, such as an `ant` CLI login with the `org:admin` scope, and then runs two commands:

```sh
terraform init
terraform apply
```